**Writing a CI lint for our Anthropic profile files. How should it treat `version`?**

Treat it as a top-level string in `major.minor` format:

```json
{ "version": "1.0" }
```

Both profile files carry it: the config at `<config_dir>/configs/<profile>.json` and the credentials at `<config_dir>/credentials/<profile>.json`. The Claude SDK writes the field automatically.

Your lint need not fail a hand-authored config that lacks the field, since the SDK treats such a file as the current version. In practice CI should see only the config file, because the credentials file is secret while the config is safe to commit.